**Q: If I block a GitHub marketplace in Claude Code by `owner/repo`, can't someone get around it by adding the clone URL instead?**

That route is covered. In `blockedMarketplaces`, the administrator blocklist, a `github` source blocks a marketplace with the same `repo`, `ref`, and `path`, and it also blocks a `git` URL to the same repository. A `git` source in the blocklist blocks its match on URL, `ref`, and `path`, plus other spellings of the same github.com repository.

For three other location types the rule is plain equality. A `url` source blocks the same URL, and `file` and `directory` sources block the same path. To block by host instead, a `hostPattern` source covers `github`, `git`, and `url` sources whose host matches.